**After running the SAST Evaluation Tool from claude-code-security-review on a PR, do I just get a number for how many vulnerabilities turned up?**

You get more than a count. The SAST (Static Application Security Testing) Evaluation Tool in anthropics/claude-code-security-review generates a JSON file in its output directory, which is `./eval_results` by default. That file records the success/failure status of the run, runtime metrics, the security findings count, and the detailed findings themselves. Those details include file, line, severity and descriptions. The tool's README gives `pr_example_repo_123.json` as an example of an output file name.